**I run Claude Code in VS Code's built-in terminal, and the view keeps snapping to the top while Claude is working. Super annoying! Would fullscreen mode help, or is this just how it is?**

That's one of the two symptoms fullscreen rendering addresses. The other is the screen flashing while tool output streams in. Fullscreen rendering is an alternative renderer for the Claude Code CLI, currently a research preview, that sends less data to the terminal per update. You'll notice the gain most in terminal emulators where rendering throughput is the limiting factor, and the VS Code integrated terminal is one of those, along with tmux and iTerm2. Run `/tui fullscreen` in your conversation to switch.